**Shortening transcript paths under a tenant's config directory**

A multi-tenant Claude Agent SDK deployment that gives every tenant its own `CLAUDE_CONFIG_DIR` can also keep the transcript paths inside that directory short. First confirm the version: at least v0.3.234 for the TypeScript Agent SDK, or v0.2.140 for the Python Agent SDK. Then confirm that a config directory maps to a single working directory and that no `SessionStore` (a transcript-mirroring adapter) is passed. With those met, add `CLAUDE_CODE_PROJECT_DIR_NAME` to the `env` option.